**Starting and stopping a Zoom cloud recording with the session on Windows**

Recording from the moment a session begins and stopping on departure takes two guarded calls in the Zoom plugin's Windows Video SDK example (anthropics/knowledge-work-plugins). Here `m_recordingManager` points to the example's `RecordingManager` wrapper. The start is conditional on a successful check:

```cpp
if (m_recordingManager->CanStartRecording()) {
    m_recordingManager->StartRecording();
}
```

The stop is skipped unless a recording is active:

```cpp
if (m_recordingManager->IsRecording()) {
    m_recordingManager->StopRecording();
}
```

The first block sits in the delegate's `onSessionJoin()` override and the second in its `onSessionLeave()` override.